The "agent loop" in Claude computer use (`computer_toolset_20260801`) is the cycle that repeats without user input. Claude answers with tool use requests, the application runs them in its environment, returns the results, and calls the Messages API again. A further `stop_reason` of `tool_use` means more actions are needed and the cycle continues. Once the task is complete, Claude replies to the user with a text response.